**Retained skill entry (MCP Skills extension)**

The retained entry, in the MCP Skills extension (`io.modelcontextprotocol/skills`), is the skill entry that a host application used to load a skill. An entry is the record returned by `skills/list` or `skills/get`, carrying the skill's frontmatter and, where it has one, its manifest of files. The host keeps this entry for as long as it acts on the skill. That period lasts at least until the skill's `SKILL.md` leaves model context, so the entry is not dropped as soon as loading finishes.